**Should I null-check the expiry on a Claude `FileMetadata`?**

*Some of our uploads are temporary and some aren't. In Java I'd normally write `if (expiry != null)`. Is that the right test?*

Test for emptiness instead. In the Claude Java SDK, `expiresAt()` on `FileMetadata`, the object describing a file in the Claude Files API, returns an `Optional`. The `Optional` is empty when the file has no expiry, and it holds the expiry when one was set with `expiresInSeconds` at upload.

```java
FileMetadata meta = client.files().upload(
    FileUploadParams.builder()
        .file(Paths.get("/path/to/doc.pdf"))
        .build());
System.out.println(meta.expiresAt()); // empty Optional: no expiry was set
```

Work through `client.files()` with no beta header, which needs SDK 2.56.0 or later. Requests that still send `files-api-2025-04-14` get the expiry back only when one is set.